`uitoolkit.hideAllComponents()` hides every component of the Zoom Video SDK UI Toolkit, the pre-built video chat interface for Zoom Video SDK. Four components also have their own show and hide methods, each taking a container: controls, chat, users and settings. The partner-built Zoom plugin for Claude lists the calls as follows.

```javascript
uitoolkit.hideAllComponents();

uitoolkit.showControlsComponent(container);
uitoolkit.hideControlsComponent(container);

uitoolkit.showChatComponent(container);
uitoolkit.hideChatComponent(container);

uitoolkit.showUsersComponent(container);
uitoolkit.hideUsersComponent(container);

uitoolkit.showSettingsComponent(container);
uitoolkit.hideSettingsComponent(container);
```